Estate and tax findings call for evaluation by the financial advisor and, where relevant, by the household's attorney or CPA. For that reason Claude's part when preparing a client meeting is to flag such findings for those people, not to act on them. The rule is listed as "No legal advice" among the out-of-scope items of `/pre-meeting`, a skill in Anthropic's Claude for Financial Advisors plugin.